Claude in Chrome sees what the user sees, just as Claude does with connectors, the direct links between Claude and a tool. On the open web, however, that includes anything the user has access to. Users should therefore be deliberate about what they give Claude access to in the browser. For sensitive sites, the advice has two parts: narrow what Claude can act on, and review the actions before approving them.